Lucía, a translator, has already had Claude fill two smudged lines on her grandmother's mole recipe through a quick online lookup with Web Search. Now she wants the whole story: the dish's history and how this version compares with other recipes she has saved.

That broader question suits Research, the Claude feature for a more thorough deep dive than Web Search. She turns it on from the (+) menu in the chat bar and asks for the full context around the recipe. Claude can draw on culinary databases, historical sources and her own saved recipes across connected tools, then synthesize everything into a cited report. Most reports finish in 5 to 15 minutes, and a complex investigation can take up to 45.